A car-wash membership app needs an agent that edits billing code, plus one helper that hunts for races and another that writes tests. The developer expects a single "create team" call. Claude Managed Agents (beta) builds such a team from three ordinary agents, each created with `client.beta.agents.create(...)` in the Python SDK. The two specialists run on `claude-sonnet-5-6` and carry no `multiagent` argument. The lead, which coordinates, runs on `claude-opus-5-6` and alone carries `multiagent`, pointing at the others by ID.

```python
reviewer = client.beta.agents.create(name="Concurrency reviewer", model="claude-sonnet-5-6", ...)
test_writer = client.beta.agents.create(name="Test writer", model="claude-sonnet-5-6", ...)
lead = client.beta.agents.create(
    name="Engineering lead", model="claude-opus-5-6", ...,
    multiagent={"type": "multiagent_20261001",
                "subagents": {"type": "enabled", "predefined_agents": [reviewer.id, test_writer.id, {"type": "self"}],
                              "inline_agents": {"type": "disabled"}},
                "workflows": {"type": "enabled", "predefined_agents": [reviewer.id],
                              "inline_agents": {"type": "disabled"}}},
)
```

Because the lead needs `reviewer.id` and `test_writer.id`, the specialists are created first. The `...` stands for each agent's description, system prompt and tools.